**How to take a built-in tool out of Claude's context**

If a built-in tool such as `Bash` should not appear in Claude's context in a Claude Agent SDK application, two routes are open. One is exclusion by name: put the plain tool name, with no scope in parentheses, into `disallowed_tools` in Python or `disallowedTools` in TypeScript. The other is exclusion by omission: set the `tools` option to the built-ins worth keeping and leave this one out.

```python
from claude_agent_sdk import ClaudeAgentOptions

options = ClaudeAgentOptions(disallowed_tools=["Bash"])
```